**Q: I dropped Anthropic's long-output note, unedited, into the system prompt for our `max` effort jobs on Claude Fable 5.1. Is that the intended setup?**

Two things need changing. The note belongs at the end of the user message, and its `[max_tokens]` placeholder should be replaced with the request's actual `max_tokens` value. For a request with a limit of 64,000, the note's first sentence becomes:

```text
Everything produced in one reply, including any reasoning or drafting done before the reply, counts toward a single limit of about 64,000 tokens.
```

The note is meant for long deliverables that Claude Fable 5.1 runs at `xhigh` or `max` effort, where the model might draft the work in its thinking and then write it again. Appended there, it makes thinking much shorter on prose and code requests. Also set `max_tokens` to leave room for both thinking and reply.